**Q: In the Anthropic Rust SDK, do I have to glue streamed events back together myself?**

My plan was to push every chunk from Claude into a `String` and rebuild the message by hand. Is there something built in?

**A:** You can skip the manual assembly. `client.messages().create_stream(params)` hands you events as they arrive from the Claude API. If you chain `accumulate()` onto that call before the `.await`, the SDK also builds the complete message while the events come in, and `final_message()` returns it:

```rust
let mut stream = client.messages().create_stream(params).accumulate().await?;
// read events from `stream` here
let message = stream.final_message().await?;
```

Watch the position: `accumulate()` belongs before `.await`. The Rust SDK is in beta, so minor releases before version 1.0 can include breaking changes.